# Questions after importing from Claude for Government Web

These answers cover Claude Desktop connected to Claude for Government, once the import from Claude for Government Web (the web app) has run.

**Can I keep talking in an old conversation?**
Yes. Send a message in it. The first time you do, Claude Desktop shows a **Resume imported session?** prompt, and you select **Trust and resume** to continue.

**I already confirmed once. Why am I being asked again?**
The confirmation is per conversation. Each imported conversation asks on the first message you send in it.

**Claude is ignoring my project's instructions. Were they lost?**
Instructions are copied along with the projects you created, but Claude doesn't follow them until you accept them. Open the project and look for the notice on its page. **Review instructions** lets you edit and save them, and **Use as is** accepts them unchanged. Claude Desktop versions earlier than 1.25927.0 follow imported instructions straight away.

**A teammate's file is gone from my project. Is that expected?**
It is. For projects you created, the import brings the files you added, while files other people added stay behind.

**Where is the project my manager shared with me?**
Projects that other people shared with you do not come over. Files you added to someone else's project are not copied either.

**Do attachments in my chats survive?**
Yes. Conversations are copied together with their attached files.